**Can I clean up the profile after leaving the admin console?**

*All our Claude Desktop devices are back on MDM after a stint on the Enterprise Admin Console. I thought the deployment mode keys were only needed once to trigger the switch, so I was about to strip them out. Safe?*

Don't remove them all. After you move a fleet off the console, the profile must keep a key that restricts the deployment mode, or `forceLoginOrgUUID` if you moved to standard Claude Desktop. On Claude Desktop 2.37337.0 or later, a device without that key goes back to the admin console's configuration at its next launch, without asking the user. If the user's sign-in to your organization has expired, or you removed the user, the app shows your organization's sign-in screen or a **Restart required** prompt instead.